**What role should the Amplitude user for Claude Tag have? I assumed the sign-in connector only reads data, so I was going to give it a broad role.**

That assumption is wrong for the sign-in route. When Claude Tag connects through **Sign in to Amplitude as Claude**, it gets Amplitude's MCP tools, and those can create and edit charts, dashboards, and cohorts in addition to reading them. A broad role would hand that editing power to everyone in the channels where the connector is on. Go project by project and give the dedicated Amplitude user the most limited role that still covers what those channels need, such as Viewer. That user's roles apply to every request Claude makes through the connector.